A newsroom developer, Gabriel, pipes Claude Code's JSON results into a publishing tool. His model goes by a gateway nickname, and he has written a filter to strip any "unknown model" notice from the output so that it can't corrupt the JSON.

He can delete the filter. The notice is the `[claude-code:unrecognized_model]` line, which Claude Code writes when it sends a request for a model ID its version doesn't recognize and no `modelOverrides` entry maps it. In non-interactive mode with `-p`, the line goes to stderr under every `--output-format`, so stdout can be parsed as it is.

The destination changes when Gabriel works interactively or uses a background session. There, Claude Code writes the line to the debug log. Running with `--debug` captures it at `~/.claude/debug/<session-id>.txt`. Versions before v2.1.233 wrote no such line at all.